Lucía maintains the provisioning script at an online bookshop. It is chatty: it prints a banner, progress lines, and finally the new machine's address. She wants Claude Desktop to run it and connect a Claude Code SSH session to the result.

That is the job of an `sshHostCommands` entry, and Desktop reads its command's output strictly. The command must print the host to connect to on standard output, print nothing else there, and exit with code 0. Lucía keeps the banner and progress lines off standard output.

The output takes one of two formats. The first is a single line, `host` or `user@host`, written like the `ssh_host` parameter of a Desktop SSH link (a `claude://code/new` link):

```text
dev@devbox-1234.example.com
```

The second is one JSON object with a required `sshHost` and an optional numeric `sshPort`.